**Briefing: What Docfarm Claims About Improving Documents**

Beyond hosting links, the Docfarm plugin's Claude marketplace listing makes three claims about making documents work better for their readers. They apply at different moments.

*Before sending.* Docfarm returns a score for a document along with targeted suggestions. The suggestions address the document's design, its content and its storyline, and they arrive before the user sends it. In the listing's words, the score and design suggestions turn an artifact "from a D into an A+."

*At viewing time.* One link can appear as slides, a self-reading deck, an A4 layout or a web portal. Which of these a reader gets, the listing says, is matched automatically to that viewer's preferred way of consuming the material.

*Over time.* The longest-range claim is that documents learn from what works. As Docfarm describes it, the system identifies winning content, benchmarks that content across the organization, and then suggests higher-performing versions of the templates that the organization already has.

*Positioning.* The same listing calls Docfarm an alternative to DocSend, Gamma, Lovable and v0, and says it is built for remote and distributed global workflows. All of these statements are the listing's own descriptions of the product.